**`path` and `query` in an srt-proxy `req` frame**

`path` and `query`, fields of the `req` frame that Anthropic Sandbox Runtime's `srt-proxy` sends its decider process, hold the request target as the client spelled it. Dot segments and percent escapes are not resolved, and `query` is left out when there is none. A decider that matches paths exactly therefore refuses an unusual spelling of an allowed path. One that matches by prefix has to refuse dot segments (`..`, `%2e%2e`) itself: `/public/../admin` begins with `/public/`, and the upstream may resolve it.